An administrator who wants Claude Code's sandbox allowlist to hold GitHub and npm and nothing a developer adds needs two keys in `managed-settings.json`. One lists `github.com` and `*.npmjs.org` as the allowed domains. The other makes the managed list the only one honored, and that key is `sandbox.network.allowManagedDomainsOnly`, set to `true`:

```json
{"sandbox": {"network": {"allowManagedDomainsOnly": true, "allowedDomains": ["github.com", "*.npmjs.org"]}}}
```